**`requires_action` in a self-hosted server's event loop**

`requires_action` is the `stop_reason.type` on a `session.status_idle` event that marks a session paused for a tool call. Client code for a self-hosted Claude Managed Agents server should keep reading when it sees this value. The first example in the hosted Session event stream guide closes the stream at any pause, so it isn't the right starting point. This Python SDK loop ends only on other idle reasons or on termination:

```python
for event in stream:
    match event.type:
        case "session.status_idle":
            if event.stop_reason.type != "requires_action":
                break
        case "session.status_terminated":
            break
```

Here `stream` comes from `client.beta.sessions.events.stream(session_id)`.